**Starting an MCP tool call and awaiting it separately**

A host application that wants more granular control could start a tool call first and wait for its outcome afterward, receiving status updates in between. Its code can assume task support, leaving the SDK to deal with the fallback internally. SEP-1686 (Tasks, 2025-10-20), the historical Model Context Protocol record of experimental tasks in the `2025-11-25` specification, illustrates this with `beginCallTool`, which returns a `PendingRequest`:

```typescript
const pending = await client.beginCallTool(
  { name: "analyze_dataset", arguments: { dataset: "large_file.csv" } },
  CallToolResultSchema,
  { keepAlive: 3600000 },
);
const result = await pending.result({
  onTaskStatus: async (task) => {
    await sendLatestStateSomewhere(task);
  },
});
```

This TypeScript-style code is non-normative pseudocode targeting the v1 SDKs.